**Hardware virtualization (Intel VT-x or AMD-V) for Claude Desktop**

Hardware virtualization is a firmware setting that must be on for Claude Desktop's virtual machine to run on Windows. On x64 devices, this means Intel VT-x or AMD-V. The virtual machine serves Cowork, the agentic workspace in Claude Desktop, and Advanced file analysis in Chat. Administrators deploying Claude Desktop for Claude for Government should turn the setting on in the firmware of each device.